**Context folder for Claude on a cloud drive: how do I hook it up?**

Ask Claude to walk you through it. A connected third-party cloud drive is one of the places where you can keep a folder of files for Claude to reference, alongside a Claude project and a folder on your computer. When you are setting up that folder with Claude and want it connected to a third-party cloud provider, request a step-by-step guide for making the connection. For example:

```
I'd like this context folder to connect to my cloud drive. Give me a step-by-step guide on how to do that.
```

Keep the conversation going, with any clarifying questions you have, until Claude has set up your folders.